Two colleagues in the same Claude Team or Enterprise organization can see different things and take different actions. One may be able to pay invoices while the other can only chat and use projects. The difference comes from the role that each person holds. Claude's built-in choices are Primary Owner, Owner, Admin and User, and a person's permissions follow from which of these they have been assigned.